**The `remaining` value of a task budget and the 400 it causes**

`remaining`, at the path `output_config.task_budget.remaining`, is the one task budget field that conflicts with on-demand compaction on the Claude API (beta, header `compact-2026-09-04`). Sending it returns a 400 error in two situations. The first is the request that sets the `compaction` parameter to ask for a summary. The second is any later request whose `messages` carry the returned `compaction` block. The field should be left out in both.